**Just connected the Claude docs MCP server. Which tools should I expect, and which should my assistant reach for?**

The Claude Platform docs MCP server provides four tools: `search_docs`, `get_doc`, `get_navigation` and `get_api_endpoint`. The first two are the ones to use whenever they are available in the session, and this server is the recommended way to fetch current platform.claude.com docs.

Confirm that the tools really belong to it: the server's name must contain `claude-platform`, as in the Claude Code name `mcp__claude-platform-docs__search_docs`. A `search_docs` tool from any other server doesn't count. Should the tools be missing, or a call to one of them fail, your assistant can use `curl` or a web fetch tool instead.